**Ending a departing employee's use of Claude**

A warehouse planner is leaving a logistics company on Friday. His manager wants him off the company's Claude subscription and is considering simply asking him to stop signing in.

There is a firmer route. The company uses Claude for Work, which covers the Team and Enterprise plans, and each such organization has a designated Primary Owner who manages members' Work accounts and all associated data. The Primary Owner can remove a member's access to the Claude for Work plan account if necessary.

The manager should therefore take the request to the company's Primary Owner, who has the ability to remove the planner's access. Members on Team or Enterprise plans should likewise know that their access to a Work account can be withdrawn by the Primary Owner.